**Questions about search, fetch and tool discovery in the Claude API**

*Is the tool search tool a variant of web search?*

No. The names overlap, but the targets differ. Web search looks across the web and lets Claude cite the results it finds. Tool search concerns tools: with it, Claude discovers tools and loads them on demand.

*A user pasted a link to a product changelog. Which tool reads it?*

That is the web fetch tool's job. Given a specific URL, it fetches and reads the content, so that Claude's context is augmented with live material from the web. Its basic version is `web_fetch_20250910`. Website publishers might retain any parameters passed in the URL when Claude fetches from their site.

*And when the user has a topic but no link?*

Use web search, whose basic version is `web_search_20250305`. A question such as "what changed in this library's latest release?" names no address, so there is something to look for rather than a page to open.

*Do domain filters treat the two web tools alike?*

Both accept `allowed_domains` or `blocked_domains`, tool fields that control which domains Claude can reach, and a request may use only one of the two. Paths are handled differently. For web search, `example.com/blog` matches `example.com/blog/post-1`. Web fetch matches on the domain only, so an entry that includes a path never matches a web fetch URL.

*An internal assistant has separate tools for billing, inventory and shipping. What helps Claude find the one that a request calls for?*

Tool search addresses that case. It provides on-demand discovery and loading of tools, so a shipping question can lead Claude to a shipping tool at the moment it is needed. If the same question includes a carrier's public notice URL, web fetch is the tool that brings that page's current content into the conversation.